**Variant manifest contract: failed variants stay in**

The variant manifest contract of the claude-for-manufacturing plugin (anthropics/claude-plugins-official) defines one row per design variant, passed from `design-space-explore` to `trade-study-report`. It states that "A failed variant is never dropped from the manifest." The contract's reasoning is that a dropped row is indistinguishable from a variant nobody considered. If failures were removed, the trade study would report a design space narrower than the one that was actually explored.